What the developer of a greeting-card shop needed was one plain string per card. Her bulk job to Claude had finished, yet saving `result.message.content` straight into the verse column stored a collection of objects instead of words.

In the Claude Ruby SDK, the content of a succeeded Message Batch result (one reply from a group of requests submitted together) is made of blocks, each with a `type`. The wording lives in blocks of type `:text`. She keeps those and joins them:

```ruby
result = entry.result
if result.type == :succeeded
  text = result.message.content.filter_map { |block| block.text if block.type == :text }.join
end
```

Here `entry` comes from `client.messages.batches.results_streaming(batch.id)`. `filter_map` drops blocks of other types, and `join` produces a single string. She also checks `result.message.stop_reason`, since `:succeeded` includes refused and cut-off replies.